The owner of a small bakery needs new visual material for the shop. She has no design training, but she can say in ordinary sentences what she wants, and she needs the result to look like her bakery rather than like a generic template.

Claude Design is a design tool aimed at this kind of request. The user describes what they want in plain language, so the input is a written description of the desired result. According to Anthropic's description of a Code with Claude session about the tool, this produces production-quality outputs, and the tool ships work in the user's own brand.

For the baker, the step is to write out what she wants as a prompt in Claude Design. The claim about production quality is Anthropic's own, stated as: "Claude Design lets you describe what you want in plain language and get production-quality outputs."